# Design note: gateway format and credentials for Claude Code

**Context.** Our developers use Claude Code, and we will place our existing LLM gateway between it and the model provider. Today the upstream is Anthropic's API. A move to a cloud provider is possible later.

**Decision 1: expose a single Anthropic-format endpoint.** We want a future provider change to be an edit to gateway configuration, with no work on developer laptops. That outcome depends on the gateway presenting one Anthropic-format endpoint no matter which upstream is behind it. The rejected option was to expose a provider's own format. It would tie Claude Code's client configuration to that provider, and it would change what Claude Code sends and which defaults it applies.

**Decision 2: one gateway credential per developer.** The provider key remains on the gateway's server side, and each developer holds a personal gateway credential. Usage then maps to an individual, and removing a departing developer's access is a matter of revoking one credential.

**What stays constant across upstreams.** Four gateway functions apply to Anthropic's API and to a cloud provider alike:

- credential management;
- usage attribution by developer or team, regardless of which provider handles the request;
- budgets and rate limits enforced in one place;
- a log of every model request, which gateways offer for compliance.

Provider switching is the one benefit outside that list, which is why Decision 1 treats it separately.